Next month the marketing team at Noor's agency moves to unified Claude, where chat and Claude Cowork share one conversation. Noor, who administers the agency's Claude Enterprise account, realizes that later numbers will mean little unless she records how the team works today.

She can build that baseline from three sources:

- **Spend report:** a CSV exported from the analytics dashboard, up to 90 days back, giving the team's spend, requests, tokens and models.
- **Analytics API activity data:** conversations, files uploaded, artifacts created and connector use by day. Only the Primary Owner can turn the API on and create the key.
- **Smart report run on chat:** the kinds of output the team produces and the spend attached to each. Smart reports are off by default and shouldn't be used for evaluating individual performance or making employment decisions.

Together they form a starting picture of the team to set later numbers against.